Progress update blocks, the thinking blocks in the Claude Messages API that are distinct from reasoning blocks, hold different text for each `thinking.display` value.

| `display` | Progress update block holds |
| --- | --- |
| `"updates"` | Summary text |
| `"titles"` | At most one title |
| `"omitted"` | Nothing |
| `"summarized"` | Summary text, with nothing that tells it from reasoning |

`"updates"` needs the beta header `thinking-display-updates-2026-08-18`, and `"titles"` needs `thinking-display-titles-2026-12-01`.